**One forgotten network locks out its users**

Leave a branch office's IPv6 range off the list, and traffic from that range can reach neither the Claude Console nor the covered Claude API endpoints. This follows from IP allowlisting (beta) being organization-wide. To avoid the lockout, an organization admin enters every public IPv4 and IPv6 address or range used for outbound traffic, across all networks, before the list is saved. An address on a home or mobile connection may be different later, with no warning. Claude Managed Agents (beta) supports the feature on the first-party Claude API only.